A technical writer wants to give Claude Code a list of five edits, one per line. Each time he presses Enter after the first item, the half-written request goes off. His workaround has been to draft the text in a notes app and paste it in.

In the Claude Code CLI, Enter submits the message. Two methods add a line break without submitting, and both work in every terminal with no setup:

- Press Ctrl+J.
- Type a backslash (`\`) and then press Enter.

He can type the first edit, press Ctrl+J, type the second, and continue until the list is complete, then press Enter once to send it. Because these two methods need no configuration, they are the dependable choice on an unfamiliar machine. Shift+Enter also works in most terminals, but its support varies by terminal emulator.